**Q: I figured that in Claude Code's `dontAsk` mode I can unlock any call as long as I write an allow rule or have a `PreToolUse` hook approve it. Are there really exceptions?**

There are. Most calls approved by `permissions.allow` rules or a `PreToolUse` hook do run in `dontAsk` mode, but neither one can approve these:

- Recognized `rm` and `rmdir` critical-path removals, such as `rm -rf /` and `rm -rf ~`.
- Reads from a network path.
- The first file transfer from your computer to each supporting connector other than Google Drive, Gmail, and Microsoft 365.
- Subscriptions to MCP events.

If your pipeline depends on one of those four, adding a rule or a `PreToolUse` hook won't get it through.